**I've learned the service-account calls in the Anthropic Python SDK. Is there a new pattern to memorize for issuers?**

There isn't. For Claude Platform's Workload Identity Federation (WIF), service accounts (non-human identities) and federation issuers (registered OIDC providers) follow the same shape in Python. `create(...)` takes keyword arguments, `list(limit=20)` returns something you loop over with `for`, and `archive(id)` takes the ID as a positional string. The archived object carries `id` and `archived_at`.

```python
import anthropic

client = anthropic.Anthropic()

for issuer in client.organization.federation.issuers.list(limit=20):
    print(issuer.id, issuer.name)

issuer = client.organization.federation.issuers.archive(
    "fdis_01ABCDEFabcdef0123456789XY"
)
print(issuer.id, issuer.archived_at)
```

For accounts, use `client.organization.service_accounts` with an `svac_` ID. Both resources belong to the Admin API and need an `org:admin` OAuth token.